The celebration message is half typed: a reworded system prompt has seemingly taken a second-hand vinyl shop's Claude-powered listing writer from mediocre to nearly perfect on its eval. The developer normally double-checks scores only when something feels off, and today nothing does.

The `/claude-api hillclimb` workflow, a loop of editing an app and re-running a fixed eval, reverses that habit in two ways. First, a result that looks too good to be true is presumed to be a measurement bug until a manual cross-check says otherwise. Second, the cross-check is a planned step rather than a lucky catch, so it does not depend on anyone growing suspicious. In practice the developer recomputes the headline score from the per-instance values in `results.jsonl` and compares it with the figure that was reported. A mean-versus-sum or similar aggregation mixup would surface there. The message waits until the hand-computed number agrees.